Each `ContentBlock` in a Claude API response can be matched by variant in the Rust SDK (the `anthropic` crate, in beta). The `Thinking` variant carries extended thinking in `block.thinking`, and the `Text` variant carries the answer in `block.text`. The final `_ => {}` arm has to stay in every such match, since the API can add variants.

```rust
use anthropic::types::messages::ContentBlock;

for block in &message.content {
    match block {
        ContentBlock::Thinking(block) => println!("Thinking: {}", block.thinking),
        ContentBlock::Text(block) => println!("Response: {}", block.text),
        _ => {}
    }
}
```